**Authenticating Claude Code with a named Anthropic profile**

Signing in to a Console account without an API key creates an Anthropic profile, and so does running `ant auth login`. To have Claude Code authenticate with a particular one, put that profile's name in the `ANTHROPIC_PROFILE` environment variable. A value exported in a shell ends with that terminal session, while a value under `env` in `~/.claude/settings.json` applies each time `claude` runs. Substitute the real name for the placeholder.

```json
{
  "env": {
    "ANTHROPIC_PROFILE": "your-profile-name"
  }
}
```